**Study notes: the availability of effort in three questions**

Effort controls how many tokens Claude spends on a response, including text, tool calls and any thinking. Its availability can be learned as answers to three questions.

**1. How many models does each cloud platform list for the Messages API?**

- 18: Claude Models on Google Cloud (Anthropic managed), Claude Models on Google Cloud (Google managed), Microsoft Foundry (hosted on Anthropic)
- 17: Amazon Bedrock (bedrock-runtime)
- 15: Claude Platform on AWS
- 11: Amazon Bedrock
- 7: Microsoft Foundry (hosted on Azure)

All seven entries support the Messages API, where the level goes in `output_config.effort`.

**2. Which cloud platforms also list Managed Agents?**

Only three do. Claude Models on Google Cloud (Anthropic managed) has 18 models, Amazon Bedrock has 17, and Claude Platform on AWS has 15. In Managed Agents the level is set as `effort` on the agent's model object, or in a session's model override.

**3. What data handling status does effort have?**

The status covers two items, zero data retention and HIPAA, and both read as eligible. The two are worded differently, though. Zero data retention eligibility comes with a condition: restrictions apply to Covered Models. The HIPAA item is simply eligible.

Exactly one endpoint is named as applicable to that status, `/v1/messages` with `effort`. An accurate summary therefore names the endpoint and keeps the Covered Models condition, because "effort is eligible for zero data retention" without that condition overstates the eligibility.